**Beyond internal routing stats, what would show that customers are better off with our Claude ticket routing? I'm new to support metrics.**

Track two outcomes.

First-contact resolution rate is the percentage of tickets resolved during the first interaction with the customer. Industry benchmarks typically fall between 70 and 75 percent, and top performers hit 80 percent or higher. A high rate indicates efficient routing and well-prepared support teams.

Customer satisfaction (CSAT) scores reflect how happy customers are with the support process overall, and they're often gathered through post-interaction surveys. Aim for 90 percent or higher; top performers often reach at least 95 percent. Both metrics can be useful with or without an LLM doing the routing.